Market snapshots, daily summaries, market hours, a clock and news are covered by five tool names in one Claude marketplace listing: `get_market_data_snapshot`, `get_market_data_daily_summary`, `get_market_hours`, `get_clock` and `get_news`. They are part of Clear Street, the plugin whose listing says it offers real time market data and finance news.